`lucid-diagram-bpmn` is a skill in the Lucid plugin for Claude that creates and edits Lucid diagrams in the BPMN 2.0 format. It handles four diagram types: process, collaboration, choreography and conversation. The starting material can be a description or an existing model. Per the plugin's marketplace listing, it is used when the user explicitly requests BPMN or invokes the skill.